**Plugin installation settings (Claude API)**

Installation settings say which members an organization-owned Plugin is for. The Claude API's beta Organization endpoints handle them with three calls. List Plugin Installation Settings returns them most recently created first. Set Plugin Installation Setting sets or changes the setting for the whole organization or for one RBAC Group, and Remove Plugin Installation Setting removes the Plugin's own setting for either of those targets.

```
GET    /v1/organizations/plugins/{plugin_id}/installation_settings
POST   /v1/organizations/plugins/{plugin_id}/installation_settings/{target}
DELETE /v1/organizations/plugins/{plugin_id}/installation_settings/{target}
```